### A failing refresh shown in `/status`

Seeing a failed refresh with a reason in Claude Code's `/status` output doesn't mean the session lost its policy. The most recent successfully computed managed settings stay active, and the notice remains until a later background run works. What counts as a failure is identical to startup, including the `timeoutMs` deadline, but the outcome differs, because a failed startup run makes Claude Code refuse to start. This is how Claude Code handles background refreshes of a `policyHelper`.